A developer at a tutoring company is planning a homework-help chat that calls Claude with Amazon Bedrock. His first sketch has the student submit a question, the server wait until the full answer exists, and the page then display it all together. A colleague asks whether students will sit patiently through that pause.

For a chat interface, the better choice is streaming with Bedrock's `converse_stream` function. Waiting for the entire response can leave users looking at nothing for 10-30 seconds. Streaming returns pieces of text as soon as they are available, which turns "submit and wait" into "submit and watch the response appear" and makes the application feel more responsive and engaging. To adopt it, the developer calls `client.converse_stream(messages=messages, modelId=model_id)` in Python, loops over `response["stream"]`, and passes each text chunk along to the student's screen as it comes in.